Which permissions let an operator put a registered customer-managed encryption key (CMEK) to use in a workspace on Claude Platform on AWS? Two sets apply. The platform treats the attachment as an operation on the workspace, so its IAM authorization comes from `aws-external-anthropic:CreateWorkspace` or `aws-external-anthropic:UpdateWorkspace`. The same principal also needs three permissions on the KMS key being attached: `kms:DescribeKey`, `kms:Encrypt`, and `kms:Decrypt`.